**`fallback` blocks report the refusal category**

Each `fallback` block in a response from server-side fallback gives the category of a refusal, so reading the blocks tells you what kind of refusal caused each switch of model. Server-side fallback is the Claude API beta (`server-side-fallback-2026-07-01`) that retries refused requests on another model. A fallback model can also answer with no `fallback` block at all. That happens when sticky routing sent the turn straight to the fallback model, in which case no model declined.